**Finding allowed hosts and the MCP server and package manager flags of an environment**

The host `"api.example.com"` appears inside an array called `allowed_hosts` in the sample environment returned by the Claude API's beta endpoint `GET /v1/environments/{environment_id}` (Get Environment). The same object sets `allow_package_managers` to true and `allow_mcp_servers` to false, and it declares `"type": "limited"`. All four fields are members of the `networking` object nested in the environment's `config`, which makes their full location `config.networking`.